**Q: Our Claude Cowork pilot went well. Which teams should get it next?**

Give priority to teams that meet two criteria. Their work should regularly produce deliverables such as reports, analyses, decks, and formatted documents. They should also already work in tools that have connectors available in claude.ai. Connectors are the links that let Claude retrieve data from an app and take actions in it.

Both criteria match how Claude Cowork is used: people delegate a multi-step task and come back to finished work, and it is most powerful when connected to their apps and data sources. An analytics group that builds monthly decks from material in Google Workspace is a good example of a team that satisfies both.